Keying verdict records on `webhook-id` ties each record to a single Inference hooks delivery. The header comes with every request Anthropic sends to an AI security server, which is the HTTPS service that a Claude Enterprise organization hosts to allow or deny governed requests. Its value is unique per delivery, and a retry after a connection failure reuses it. If your server records the verdicts it returns, the original attempt and its retry resolve to one key. Only Claude Enterprise organizations have Inference hooks.